Ingrid runs architecture review for five tech leads, and each proposal arrives in a different layout. Meetings drift into formatting comments. After one good drafting session in Claude Cowork, she wishes she could keep the corrections she made.

She can. A plugin skill such as the Engineering plugin's `/system-design` is a starting point that she can customize, or she can save the task as a skill of her own. It takes a few minutes of conversation:

```
Make what we've done in this task so far into a skill, or edit the /system-design skill with my feedback.
```

The customized `/system-design` carries her template, prior-art sources and reviewers' standing questions. Shared with teammates, it makes every RFC (request for comments) arrive in the same shape, so review time goes to the decision.